**I built an agent on Managed Agents and want a security check of its configuration, but I don't want a tool rewriting my settings. Can Claude Code just look and report?**

Use `/claude-api managed-agents-secure`. Claude Code added it in version 2.1.304 on October 19, 2026. The command takes a Managed Agents agent's settings and compares them with the security guide that Anthropic publishes. It makes that comparison without changing anything, so the agent's configuration stays as you left it, and any edits afterward are yours to decide on and make. Run it from a Claude Code session:

```
/claude-api managed-agents-secure
```